Claude Fable 5 uses effort, set through `output_config.effort` in the Messages API, as its primary control for balancing intelligence, latency and cost. The default, `high`, is the starting point for most tasks. `xhigh` is for the most capability-sensitive workloads, and `medium` or `low` is for routine work. Reduce effort when a task completes but takes longer than necessary, or for a faster, more interactive style. Lower settings still perform well, often exceeding `xhigh` performance on prior models. At `high` and `xhigh`, set a large `max_tokens`, the hard limit on thinking plus response text.